A purchasing manager has a deadline on Friday and wants to know whether she can tell the assistant to push a quote package through despite whatever problems it finds. With the `supplier-quote-request` skill in the Claude for Manufacturing plugin (published in the anthropics/claude-plugins-official repository), the answer depends on the problem. Most of the skill's work is assembling the package for a supplier and reporting what is missing, and she decides what to do about those items. Two conditions are treated differently and block the work: a revision mismatch between the document library and the ERP item master, and restricted data such as ITAR, EAR or export-controlled technical data. The skill calls these its two hard stops. Its reference file says of them that "no amount of user insistence converts them into a warning," so repeating the request does not turn either one into an advisory note.